Every step of a Claude-powered website-testing agent captures a screenshot, and the eval logger pastes each one into the transcript as encoded text. The files are huge, and a reviewer scrolls through screens of random characters to find one sentence.

For eval hill-climbing (`/claude-api hillclimb`), traces are the per-case transcripts used by the report and by the analyzer subagent that proposes changes. Raw base64 or binary blobs don't belong in them, because they bloat the file and render as noise. The logger should write each image or binary payload to a sidecar file, a separate file stored outside the trace text, and leave a markdown reference where the payload appeared. A bare placeholder is the fallback only when a payload genuinely isn't worth keeping:

```
<[binary: 12kB]>
```

Screenshots that explain why a case failed belong in sidecar files.